A contractor moving a client's parser to another language notices that one agent split a long file into three pieces while another merged two small files. He wants a rule that stops this.

Anthropic's Claude Code Migration Kit has a rulebook template, `templates/RULEBOOK.md`, that every implementer, reviewer and fixer reads before touching code. Its section on naming and output paths asks him to fill in a mapping:

```
Source `[path pattern]` → target `[path pattern]`
```

The governing rule is "One source file, one target file, no exceptions without a rule here." A split or merge is allowed only if the rulebook itself contains a rule permitting it. The same section leaves two more placeholders for him to complete: a module/package naming rule and a test file naming rule. These rules matter because the run detects finished work by output files existing on disk.